**Questions developers ask before turning on fallback credit**

*What does the feature do?* When a Claude model refuses a request, the refusal can carry a fallback credit token. A retry on a permitted fallback model redeems that token for a credit on the part of the prompt that the first model read from its cache. The feature is in beta, and the header that enables it is `fallback-credit-2026-07-01`.

*Which models support it?* Ten do: claude-fable-5-2, claude-mythos-5-2, claude-fable-5-1, claude-mythos-5-1, claude-fable-5, claude-opus-5-6, claude-opus-5-5, claude-opus-5, claude-sonnet-5-6 and claude-sonnet-5-5.

*Can I retry on whichever model I like?* Not with the token. The retry's model must be a permitted fallback model for that refusal. Otherwise the API answers ``fallback_credit_token: is not valid for model `{model}` ``, and you either switch to a permitted model or drop the token.

*Does it work outside the Claude API?* Yes, also as a beta. Besides the Claude API, it is offered on Amazon Bedrock (bedrock-runtime included), Claude Platform on AWS, Microsoft Foundry, and Claude Models on Google Cloud in both the Anthropic managed and Google managed forms. Amazon Bedrock and the Google managed offering have no workspaces, so the token there is bound to your caller identity.

*My refusal came back with no token. Can I still retry?* You can: send the retry without one. Then look at how the token was absent. If the field is missing altogether, add the `fallback-credit-2026-07-01` beta to the first request. If the field is present and `null`, the most common cause is that the request read nothing from the cache.